**Decision guide: checking a need against the Zoho Sprints connector**

A team that is considering the Zoho Sprints connector in the Claude marketplace on claude.com can compare its needs with three statements in the listing.

1. **Is the goal to run agile work through an assistant?** The listing presents the Zoho Sprints MCP Server as a way for AI assistants to manage agile projects, sprints, development workflows and work items through natural language. (An MCP server, named for the Model Context Protocol, supplies tools that an assistant can call.) A team that wants to ask for such work in ordinary sentences matches that stated purpose.

2. **Does the work involve making changes?** Suppose a team lead wants an assistant to set up a new sprint and then revise a work item. Both requests fall within what the listing claims, which is that the connector can create, update and manage sprints, work items and project activities. That claim holds only with the required permissions, so the lead's two requests depend on those permissions being in place.

3. **Which tools come with the connector?** The listing names four of them: `ZohoMCP_listTools`, `ZohoMCP_getSchema`, `ZohoMCP_getFeatures` and `ZohoMCP_executeTool`. Someone reviewing the connector before adding it has these four names to account for.

When the purpose fits and the required permissions are available for any creating or updating, the listing's "Add to Claude" button is the place to add Zoho Sprints.